**Q: More skills and automations means more reliable results from Claude, correct?**

Not according to Kate Hostetler, Senior Product Marketing Manager at Miro. In Anthropic's Q&A on Claude Cowork she named overbuilding as one of two extremes that teams get wrong when adopting AI. Piling on skills and automations is tempting, she said, but the trap is failing to maintain them. Teams end up with skills that contradict each other, or skills so long or detailed that nobody really knows what is in them. Her verdict on the result: "That clutter makes Claude less reliable, not more." The other extreme she described is never customizing Claude to the team.